**Worked example: from queue review to approved reply with the Gleap plugin for Claude**

A support agent wants to handle a Gleap support queue, the set of waiting customer tickets, from inside Claude. The Gleap plugin, found in the Claude marketplace at claude.com/marketplace/plugins/gleap, is built for this. The steps below pair each request with the skill (one of the plugin's task-specific components) that the listing says is meant for it.

**Step 1: Review the queue.** The agent asks Claude to triage the inbox. Requests to triage or to review the queue are the intended use of `triage-inbox`. This skill finds what needs attention now in the Gleap support inbox and groups it by theme. For every ticket, it also proposes an assignment and a priority.

**Step 2: Ask for a response.** Having picked one ticket from the triage results, the agent asks Claude to reply to it. That wording matches `draft-support-reply`, which is meant for requests to answer, reply to or respond to a ticket, and for requests to write a customer response. The skill produces a draft that is grounded in two things, the help center and the customer's history.

**Step 3: Approve the draft.** The agent reads the proposed reply and decides whether it should go out. Under the plugin's description, replies to tickets are "sent only after you approve them," so the draft from Step 2 is not sent until the agent gives approval.